Mandiant found ransomware operators actively targeting backup infrastructure, identity services and virtualization management planes. Anthropic's Michael Moore cites the finding in "Seven security projects for defenders to start now" (December 18, 2026) as a sign that attackers understand the importance of recovery. He recommends keeping immutable backups in a separate administrative domain, using credentials that don't depend on the production directory, and testing full restores on a schedule.